After a `409`, a climbing gym chain's automation marks the task "nothing happened" and moves on. Later, staff notice that Claude is replying differently in a channel that two workspaces share.

In the Claude Tag API (beta, Claude Enterprise only), "nothing happened" is the usual outcome: a `409` leaves all of the requested changes unmade. Two cases break the pattern.

The gym hit one of them. On a channel shared across workspaces of an Enterprise Grid, a change to the reply mode might have taken effect despite the `409`. Reading the channel shows whether it did.

The other case is channel setup. A setup request might have set the channel up, and it signals this by returning the code `slack_channel_set_up_settings_conflict`. The automation should handle both cases separately before recording a `409` as a no-op.